**`write:plugins`: uploads only, or more than that?**

More. On an Enterprise Admin API key, `write:plugins` grants every `POST` and `DELETE` endpoint of the Plugins API, which is available to Claude Enterprise organizations only. A key with this scope can:

- create a plugin
- create a new version of a plugin
- change the served version, the one members get
- delete a plugin
- set and remove installation settings, which control who can use a plugin
- set a marketplace's default installation setting
- validate a marketplace

What it leaves out is reading. The scope does not grant any `GET` endpoint, so a key holding only `write:plugins` can delete a plugin but cannot list plugins or download their files.